**Is one managed setting enough to disable Claude Code prompt suggestions for my whole organization?**

*I administer our rollout. I put `promptSuggestionEnabled: false` in managed settings and figured I was done.*

You've done half of it. Prompt suggestions, the next prompts Claude Code proposes after Claude responds, are also controlled by the environment variable `CLAUDE_CODE_ENABLE_PROMPT_SUGGESTION`, which takes precedence over the setting. A user could therefore turn suggestions back on with their own copy of that variable. Close the gap by also setting the variable to `false` under the managed `env` key:

```json
{
  "promptSuggestionEnabled": false,
  "env": {
    "CLAUDE_CODE_ENABLE_PROMPT_SUGGESTION": "false"
  }
}
```

With both entries in managed settings, users can't re-enable suggestions through an environment variable of their own.